# Briefing for cookbook contributors: faults flagged before the conclusion

**Purpose.** Anthropic's claude-cookbooks repository includes a skill named cookbook-audit, which guides Claude through a rubric-based review of a notebook. This briefing covers what it flags in a notebook's introduction, setup and code.

**Introduction: three faults.** An opening such as "We will build a research agent using the Claude SDK..." is flagged for leading with machinery. A list of SDK methods or tool capabilities counts as a feature dump. Learning objectives, the stated outcomes for the reader, are flagged when vague, as in "Learn about agents" or "Understand the API". The skill wants the problem framed first and the objectives made specific and actionable.

**Setup: four faults.** Two concern installation: pip install output left noisy for want of `%%capture`, and several separate pip install commands. One concerns credentials, namely this line used in place of dotenv:

```python
os.environ["API_KEY"] = "your_key"
```

The fourth is repeating hardcoded model names across the notebook rather than defining a `MODEL` constant. A clean setup, by the skill's description, has grouped installs, dotenv and constants.

**Code presentation: four faults.** Too little explanation is flagged at both ends of a code block, whether the text introducing it is absent or nothing afterward says what was learned from running it. Too much is flagged as well. Comments should not spell out "what" the code does, since code should be self-documenting, and obvious code should not be over-explained. The pattern to follow puts context ahead of the code and insights behind it, and reserves comments for "why."